A sandbox in Claude Tag (Claude working in Slack channels) is the computer where Claude runs commands and keeps working files for a task. It is temporary. A few minutes after a session finishes its turn, the sandbox is released. When the next message arrives in the thread, the same session resumes in a fresh sandbox. This cycle of release and resumption repeats for as long as people keep using the thread.